**My C# build can't find `PermissionDeniedException`, which is what our PHP service catches for Claude linked billing 403s. Different name?**

Yes. In the Anthropic C# SDK it is `AnthropicForbiddenException`. For linked billing (beta) refusals, the names are:

| SDK | `402` | `403` | Error code |
| --- | --- | --- | --- |
| C# | `AnthropicPaymentRequiredException` | `AnthropicForbiddenException` | `ErrorCode` |
| Java | `PaymentRequiredException` | `PermissionDeniedException` | `errorCode()` |
| PHP | `PaymentRequiredException` | `PermissionDeniedException` | `getErrorCode()` |
| Go | `*anthropic.Error` | `*anthropic.Error` | `ErrorCode()` |

Ruby's classes are `Anthropic::Errors::PaymentRequiredError` and `Anthropic::Errors::PermissionDeniedError`. Go uses one type for every status, so check its `StatusCode` to tell a `402` from a `403`. In the other languages, each class covers all errors with its status, and the error code distinguishes them.